The custom testbench in the Anthropic–Diode Computers reference design task graded each circuit board reference design that Claude generated. It encoded higher-level requirements, such as "at least 22uF of capacitance between power and ground", instead of absolute assertions about individual components, such as "a 20uF capacitor between power and ground". Chip documentation is often underspecified about the exact components and parameters required for operation. The aim was to keep the signal the model gets accurate but not overly restrictive.